A systems administrator wrote a long, accented explanation for why secure-shell connections are blocked. In a colleague's terminal it arrived truncated and full of escape sequences.

For SSH destinations (port 22), Anthropic Sandbox Runtime (srt) delivers a reason from `network.deniedDomainReasons`, the map from denied entries to explanations, in-band as well as in the violation line. An SSH client tunneled through a no-auth SOCKS ProxyCommand, such as BSD `nc -X 5`, receives an SSH disconnect before key exchange whose description is the reason, and OpenSSH prints it verbatim.

OpenSSH truncates the text and escapes non-ASCII characters, so such reasons should stay under about 400 ASCII characters and put the imperative first. Her rewritten entry leads with the instruction:

```json
{
  "github.com:22": "Use an https:// remote; SSH pushes to GitHub are blocked"
}
```